**As an org admin, I'm tired of clicking through the Claude Console to see what API keys we have. Is there anything I can script against?**

Yes, the Admin API on Claude Platform has endpoints for organization admins who automate key management, including List API Keys and Retrieve API Key.

The `status` field is useful in a script: a disabled key reports `"inactive"`, a re-enabled key reports `"active"`, and a deleted key still shows up in List API Keys as `"archived"`. Keep the `anthropic-workspace-id` header off these calls, because Admin API requests refuse it. Expect a partly hidden hint of each key's secret in the responses, never the full secret.